EFS, Anthropic's Enterprise Frontier Safeguards beta, is closed to any organization that has HIPAA readiness turned on. On Claude Platform there is a second condition: accepting the terms grants EFS access only to organizations that don't process protected health information (PHI). Holding a Business Associate Agreement (BAA) with Anthropic leaves that condition exactly as it is, so an organization that processes PHI stays without access whether or not a BAA exists.